**Q: commerce-agents merchant agent on Managed Agents: where's the config, and what's in it?**

Two files under `merchant-agent/managed-agents` in anthropics/commerce-agents define the hosted agent. The manifest is `merchant-agent/agent.yaml`. It sets the model and effort, and it declares 5 skills, 18 merchant tools and 4 presentation tools. The merchant tools come from an MCP server that the business hosts, and the presentation tools are custom tools that the business's portal executes.

The second file, `merchant-agent/system.md`, is the system prompt. It is derived from `merchant_agent.prompt.build_static_system`, and its header lists what differs from that function's prompt.